A profit and loss statement (P&L), a balance sheet, or an aging report for accounts receivable (A/R) or accounts payable (A/P) can be run inside Claude through a plugin from the Claude marketplace. Those reports are the examples its listing gives of what it can produce from client books. The plugin is called Intuit Accountant Suite.